**Worked example: three sessions against one profile grant**

Suppose a Windows machine runs Anthropic Sandbox Runtime (Windows support is in alpha) and has a profile grant recorded, meaning that sandboxed commands can read the listed directories of the user profile. Three sessions run one after another with different `filesystem` settings.

The first session works in a project directory and denies one file in it:

```json
{
  "filesystem": {
    "denyRead": [".env"],
    "allowWrite": ["."]
  }
}
```

This combination is valid, because a read-denied file may sit inside an `allowWrite` root. The deny applies on top of the profile grant. The `srt-win` binary writes it for this session on each granted path that it covers. Had the session listed files under `credentials.files`, they would be handled the same way, including entries with `mode: "mask"`: on Windows, masking a file makes it unreadable.

The second session shuts out the profile altogether:

```json
{
  "filesystem": {
    "denyRead": ["~"]
  }
}
```

With `denyRead: ['~']`, nothing in the user profile can be read while this session lasts.

The third session sets no `denyRead` and no `credentials.files` entries. It reads the profile again as the grant allows. Neither earlier restriction carried over, since each deny belonged to the session that asked for it, was released at that session's end, and was never recorded with the grant.